**Q: My agent ran out of turns and my program crashed, even though I had already received a result message. I thought the Claude Agent SDK loop would simply end there?**

It doesn't end quietly after an error. A single-shot `query()` first yields the error result and then raises in Python or throws in TypeScript. Hitting the turn limit (`maxTurns` in TypeScript, `max_turns` in Python) is one such case: the result message has the subtype `error_max_turns`, and the error that follows includes `Reached maximum number of turns`. Wrap the message loop in `try`/`catch`, or `try`/`except` in Python, to exit cleanly:

```typescript
import { query } from "@anthropic-ai/claude-agent-sdk";

try {
  for await (const message of query({
    prompt: "Create a static website",
    options: { maxTurns: 15, permissionMode: "acceptEdits" },
  })) {
    console.log(message.type);
  }
} catch (error) {
  console.log(`Session ended with an error: ${error}`);
}
```